**Experienced with Zoom OAuth, new to Workspaces. What covers the calendar free/busy calls and the list of workspaces released by timeout? All `workspace:` scopes?**

Not all of them. List released workspaces by timeout uses a Zoom Rooms scope, `zoom_rooms:read:list_release_infos:admin`, even though the Zoom plugin's granular-scopes reference (in Anthropic's knowledge-work-plugins repository) files it with the Workspaces endpoints.

The two calendar calls do use the `workspace:` prefix. Get Workspace Calendar Free/Busy Event requires `workspace:read:workspace:admin`, and Set Workspace Calendar Free/Busy Event requires `workspace:write:workspace:admin`, the same scope listed for Create a workspace. All three endpoints appear only with `:admin` scopes.